For an internal timeline, an engineering manager named Viktor is recording when his team could first have called Claude from C# with a dedicated client for Foundry. Two engineers gave him different dates, 1 December and 10 December 2025, and each insists on being right.

Both have grounds. The release history of `Anthropic.Foundry`, the Foundry package of the Anthropic C# SDK, listed the addition of the Foundry client twice: under version 0.1.0, dated 2025-12-01, and again under version 0.2.0, dated 2025-12-10. Additional client methods for positional parameters, which are arguments identified by their order, were likewise listed under both versions. Viktor can record 0.1.0 on 2025-12-01 as the earliest listing of the Foundry client and note that 0.2.0 on 2025-12-10 repeated the same entries.